An open-source maintainer, Tobias, has pushed his catalog of Claude Code plugins to a GitHub repository. Contributors keep asking how to get them, and he wants a single line for the README.

For a Claude Code plugin marketplace (a `marketplace.json` catalog of plugins) hosted on GitHub, that line is the add command with the `owner/repo` shorthand. Users type it inside a Claude Code session:

```
/plugin marketplace add your-org/your-marketplace
```

Tobias replaces `your-org/your-marketplace` with his own owner and repository names. His README should also list the prerequisite: each user needs `git` installed on their machine. If he ever makes the repository private, the command alone won't be enough, because every user must then also be granted access to that repository.